Tomasz coordinates clinical studies at a hospital. His whole experience with AI amounts to watching a colleague use it once, and he assumes any course on the subject is written for programmers. He nearly skips a link a friend sent him.

The link points to AI Fluency for Scientists (beta), a Claude Academy course, and Tomasz is squarely in its audience. It is built for working scientists in the life sciences across three kinds of work: bench, computational and clinical. A pipetting postdoc, a bioinformatician and a clinical researcher like Tomasz are all intended learners.

No AI experience is needed, so his lack of background isn't a reason to wait or to take a preparatory course first. He can begin at the opening section, Lay the groundwork.